**Is declaring the text editor tool enough for the sample computer use loop to handle it?**

*I plan to add `text_editor_20250728` beside `computer_toolset_20260801` in Python and assume the loop picks it up.*

It won't. The sample agent loop is built for a `tools` array that declares only the computer use toolset, and its `process_tool_calls` helper answers only computer use member calls. Completion is judged like this:

```python
tool_results = process_tool_calls(response)
if not tool_results:
    return messages  # No more tool use; task complete
```

A turn containing only a text editor call yields no answered calls, so the loop treats the task as finished. Whenever you declare other tools, whether the text editor or bash (`bash_20250124`), dispatch their `tool_use` blocks in the same pass as the computer calls, so their results go back with the rest.